**Answering night and weekend inquiries**

New inquiries can reach a small business in the evening or over the weekend. The Claude for Small Business plugin has a workflow that replies to them with real meeting times and records them in the owner's CRM, the system that tracks customers and leads. Replies are staged for approval at first, and an owner who trusts the workflow can let it run on its own schedule. Its command is `/speed-to-lead`.